Project tag endpoints in the Admin API can answer `404` for a claude.ai project that exists and belongs to your own organization. Two causes are named for that case: the project is protected with trusted devices, or claude.ai created the project for a feature of its own. Other causes are possible as well. The endpoints are in beta for eligible Claude Enterprise organizations, and they read and set project tags, the labels such as `cost_code` that group usage and cost in reports.